**Q: Which Claude Platform workspace should get our Azure key? We have a busy production one, and I could also make another.**

A new workspace is the better choice. When you set up a customer-managed encryption key (CMEK) with Azure Key Vault, data that already exists in a Claude Platform workspace stays under Anthropic's key. Your busy production workspace would therefore keep its earlier data under Anthropic's key even after the setup, which is why a new workspace is ideal.

One condition applies whichever you pick: the workspace must be one that retains data. Confirm that before you add the key, and note that the setup on Claude Platform has to be done by an Organization Admin.